**Q: What's the "break map" in the support-desk as-tool plan?**

It is a table in the plan from `anthropics/single-agent-loop-kit` (audit date 2026-10-09) that lists which eval tasks would notice each kind of break. It covers seven kinds: dropped handoff, lost rule, shortcut, wrong pick, unwanted write, lost thread and unhappy path. For a lost thread, for instance, it names t10 (claims, three turns) and t17 (returns, two turns). For a wrong pick, one of the tasks is t15, a broken kettle that the customer wants returned, not diagnosed. An entry of "none" marks a gap to raise. The lost thread row has one for diagnostics, and the unhappy path row has one for a serial number that does not exist.